Claude Tag in a Slack channel acts with credentials of its own rather than with those of the person who tagged `@Claude`. These credentials are service accounts, provisioned by an admin. When Claude queries a connected service for someone in the channel, the query runs with the channel's credentials, whoever made the request. One exception exists: for a user's own requests, Claude can also use the connectors on that user's claude.ai account, once the user allows it.